`report.json` is written to the output folder named by the demo of the pull request review crew in claude-quickstarts. It lists every finding and why it stood or not. The same folder can be passed back to the demo to see how the crew reviews a second push to the same pull request:

```bash
python demo.py --later FOLDER
```

Both this command and the plain `python demo.py` accept `--setup`, with values such as `cheap` or `thorough`.